The head of human resources at a century-old engineering firm hears colleagues describe AI only as a way to get routine chores done faster. She suspects there is more to it and wants an argument to bring to them. Anthropic's Enterprise AI Transformation Guide argues that "the real transformation goes deeper than task automation." In its account, AI-first organizations make better decisions faster, experiment continuously, and unlock insights buried in decades of institutional knowledge. The guide adds that they turn every employee into a power user and every process into an opportunity for innovation. For her firm, the point about institutional knowledge speaks to its long history, and the point about employees speaks to her own role. She can cite these as Anthropic's claims about what AI-first organizations do.